Slow supplier lookups used to silence the assistant of a wedding planning app, so its developer switched on the setting that lets the agent keep talking. She now wonders whether that setting adds anything to each request, even for a one-line question about napkin colors.

The setting is async tools in Claude Managed Agents (beta, header `managed-agents-2026-04-01`), enabled at session creation with `async_tools` set to `{"type": "enabled"}`. The agent then makes its tool calls from short scripts that it writes. To make that possible, the server provides two tools: one that starts scripts and one that waits. Both definitions count toward the input tokens of every model request in the session, so short exchanges carry them too. Because the setting can't be changed after creation, she should include those tokens in her estimate before she creates the session.